**`--output-format stream-json --verbose` for permission tool diagnosis**

Adding `--output-format stream-json --verbose` to a `claude -p` command shows whether Claude Code connects to the MCP server behind `--permission-prompt-tool`. Rerun your own command with the two flags, for example:

```bash
claude -p "your prompt" --permission-prompt-tool mcp__permissions__approve --output-format stream-json --verbose
```

Find the output line containing `"subtype":"init"` and look at its `mcp_servers` field, which should list the server as `connected`. Also confirm that the name given to the flag matches the `mcp__<server>__<tool>` name the server exposes.